The `read_resource` method in a Python Model Context Protocol (MCP) client takes a URI string and returns the content of the server resource it names:

```python
async def read_resource(self, uri: str) -> Any:
    result = await self.session().read_resource(AnyUrl(uri))
    resource = result.contents[0]

    if isinstance(resource, types.TextResourceContents):
        if resource.mimeType == "application/json":
            return json.loads(resource.text)

    return resource.text
```

It requests the resource through the session, takes the first item of `contents`, parses text resources with the `application/json` MIME type, and otherwise returns the raw text. It relies on `import json` and `from pydantic import AnyUrl`.